**The admin ceiling on a tool's permission (TypeScript Agent SDK)**

An organization admin can set an upper limit of `'allow'`, `'ask'` or `'blocked'` for an individual tool. In the TypeScript Agent SDK, the field that represents this ceiling is `org_max_permission` on `McpServerToolPolicy`. It does nothing for in-process MCP servers, so application code should omit it and use `permission_policy` to require approval or block a tool:

```typescript
tools: [{ name: "delete_record", permission_policy: "always_deny" as const }]
```

Policy lists need at least Agent SDK v0.3.301 and Claude Code v2.1.301, and `always_deny` removal needs Claude Code v2.1.324.